**Q: What's in Anthropic's commerce agent repo?**

Three things. Anthropic's open blueprint for commerce agents on Claude is a single forkable repository that holds two agents, four vertical implementations, and a Claude Code plugin. The two agents are a consumer agent, which is customer-facing, and a merchant agent, which is internal. The four verticals, meaning industry-specific versions, are retail, travel, telecom, and entertainment. The Claude Code plugin is there to wire the blueprint to a company's own catalog. Anthropic describes the whole package as its best practices from commerce teams.